**AI Producer by OpusClip: Editing a Talking-Head Video in Chat**

AI Producer by OpusClip is a connector in the Claude marketplace on claude.com, where it carries the tagline "Edit videos with AI" and an "Add to Claude" link. According to its listing, the connector lets a user create an editable talking-head video in chat. A talking-head video is one built around a person speaking on camera.

The listing describes the work in stages. It begins with the user uploading footage. The user then directs the edit in the conversation, and four kinds of direction are named: cuts, captions, reframing and motion graphics. The last stage takes place in the AI Producer preview, which the user opens to refine the video or to export it. In the listing's own words: "Upload footage, direct cuts, captions, reframing, and motion graphics, then open the AI Producer preview to refine or export."

The connector comes with a set of named tools. Six of them have names that refer to the content of a video or to how it is edited:

- `build_captions`
- `enhance_voice`
- `find_broll`
- `frame_speaker`
- `get_transcript`
- `get_editing_preset`

Two of these names echo the kinds of direction that the listing describes. Captions appear in `build_captions`, and the framing of the person on screen appears in `frame_speaker`. The other four name things that the short description does not mention: voice, b-roll (supplementary footage), a transcript and an editing preset. The marketplace entry gives these tools by name only, so their parameters and outputs cannot be read from it.